# Build log: adding OpenTelemetry to a TypeScript agent project

**Morning.** The project uses the Anthropic TypeScript SDK, with a web service and an environment worker in a Managed Agents self-hosted sandbox. Importing `@opentelemetry/exporter-trace-otlp-http` failed with "Named export 'SeverityNumber' not found". The cause is a version conflict: from 0.300.0, the exporter needs a newer `@opentelemetry/api` than `@opentelemetry/sdk-trace-node` allows. Keeping `@opentelemetry/sdk-trace-node` would have meant pinning:

```bash
npm install @opentelemetry/exporter-trace-otlp-http@"<0.300"
```

We wanted the latest exporter, so we removed `@opentelemetry/sdk-trace-node`, installed its replacements, and set up the tracer provider (the object that creates spans) the way the Anthropic SDK tracing setup shows:

```bash
npm install @opentelemetry/api @opentelemetry/sdk-trace @opentelemetry/context-async-hooks @opentelemetry/core
```

**Midday.** SDK spans arrived in the observability platform, but they weren't nested under the web service's spans. Nesting needs two things: the SDK call happens inside one of our own spans, and the tracer provider is registered correctly. Moving the call inside the request handler's span fixed it. A colleague working with the Go SDK added a related rule: a Go tool's own spans nest under the tool span when they start from the `ctx` that the tool runner passes in.

**Afternoon.** Tools run in the sandbox had no spans. We had assumed that the Claude API would report them, but the sandbox runs those tools, so their spans come from the SDK. The environment worker emits them in the Python, TypeScript, and Go SDKs. We repeated the full tracing setup in the worker's process (install, tracer provider, exporter, options) and allowed traffic from the sandbox to our OpenTelemetry Collector. Allowing traffic straight to the observability platform is the other choice.